# Troubleshooting: a Claude Code configuration edit has no visible effect

Configuration files in Claude Code do not all reload the same way, so start by identifying which kind you changed.

**You added or edited an output style.** An output style is a Markdown file, for example in `.claude/output-styles/`, containing instructions that adjust how Claude works. In the terminal these files are read at startup. Restart Claude Code to pick up the new or changed style.

**You edited a settings file.** Claude Code reads `.claude/settings.json`, `.claude/settings.local.json` and `~/.claude/settings.json` when the session starts. Most edits, though not every one, also apply to the running session.

**You rebound a key.** The file `~/.claude/keybindings.json` changes keyboard shortcuts in the interactive CLI and is hot-reloaded on edit, so restarting is unnecessary. Run `/keybindings` in a session to create or open the file, and compare your chosen key with the reserved shortcuts, which you should check before picking one.

**You changed a theme.** The `~/.claude/themes/` directory is read at session start and hot-reloaded whenever its files change. Run `/theme` to see whether your theme is listed.

**A workflow command is missing.** A dynamic workflow is a `.js` file in `.claude/workflows/`, a script that the runtime executes to spawn and coordinate many subagents. Saved workflows run as `/<name>` commands, and they load at startup only when workflows are on. The way to add one is to have Claude write the workflow, run `/workflows` in the session, and save it to that directory.